**A repeated disconnect message in Claude Tag**

A disconnect message from Claude Tag, which begins "I got disconnected partway through and may not have finished" or "I lost my connection", can come back after you mention `@Claude` in the Slack thread. A repeat like this means the problem hasn't cleared yet. Give it a few minutes, then mention Claude once more in that same thread.